**Q: I'm new to the Claude API. Do I have to wait for the whole answer to be finished before I can show my users anything?**

No, the Messages API supports streaming. A streamed response is delivered incrementally through server-sent events, so the model begins sending its answer before the full output is complete. Your application can handle the output as it comes in, for example by updating the user interface or doing other work in parallel. This can significantly improve how responsive the application feels, because people watch the answer appear in real time. A relevant metric for streaming is time to first token (TTFT), the time from sending the prompt until the first token of the response is generated.